Photographers using a cloud gallery service file tickets at all hours about failed uploads and print orders. The backend lead would like each new ticket to set the Claude-based sorting code in motion, without that code having to go looking for work.

That arrangement is push-based integration, and webhooks drive it. The support ticket system triggers the team's code by sending a webhook event to their routing service. The service then uses Claude to classify the ticket's intent and routes it. Compared with pull-based integration, where code fetches the latest tickets on a schedule, the push-based design is the more web-scalable one.

It comes with a requirement: the team has to expose a public endpoint for the webhook events to reach. The lead wraps the routing script in a service, makes that endpoint available, and confirms that the ticketing system's APIs support this approach.